**Q: Our managed plugin's model-switch checks don't seem to run in Claude Code. How do I find out why, and get them going again?**

Those checks are PreModelSwitch hooks, and they don't run if the managed plugin or its hooks failed to load. Work through these steps:

1. Run `/plugin` in your session and open the **Errors** tab.
2. If it lists nothing, start a new session from your shell with `claude --debug`, switch to a different model, and read the debug log.
3. Once you've fixed the plugin, or a plugin update has brought your admin's fix to your machine, run `/reload-plugins` in your session.

Until the hooks run again, a switch they would have blocked can go ahead.